Out of habit, Dmitri is about to paste his organization's publishing token into the repository's ordinary secrets list, next to everything else. For an organization token used with the MCP Registry (in preview), `MCP_GITHUB_TOKEN` belongs somewhere else: stored as an Environment secret on the GitHub environment named `mcp-registry-publish`.

The reason is reach. A plain repository secret is exposed by default to code that any repository writer can trigger, while an environment secret can be read only by a job that declares the environment:

```yaml
jobs:
  publish:
    runs-on: ubuntu-latest
    environment: mcp-registry-publish
```

That line alone is no protection. Dmitri needs to save the token on the environment itself and then configure the environment, restricting it to the default branch and/or release tags and, for the strongest control, adding a required reviewer.